Amara fixed a bug in her Claude Code plugin and pushed the commit, yet a teammate still sees the old behavior. He added her marketplace (the catalog listing the plugin) from its repository, and when he runs `claude plugin update` he gets this:

```
<name> is already at the latest version (1.0.0).
```

The cause is in `plugin.json`. Amara set `version` and then pushed commits without changing it. In that case, users who added the marketplace from its repository keep the old copy.

She can resolve it by incrementing `version` now and on every release from here on. Alternatively, since her marketplace is git-hosted, she can omit `version` so that Claude Code uses the commit SHA; she would then drop `--strict` from `claude plugin validate`, because that flag fails on a missing `version`.